Three values fill the URL when a Managed Agents session is permanently deleted through `claude.googleapis.com`: the project after `projects/`, the workspace ID after `workspaces/`, and the session ID at the very end. The request uses the DELETE method against this address:

```
https://claude.googleapis.com/v1/projects/$ANTHROPIC_GOOGLE_CLOUD_PROJECT/locations/global/workspaces/$ANTHROPIC_GOOGLE_CLOUD_WORKSPACE_ID/invoke/v1/sessions/$SESSION_ID
```

Because the workspace ID is part of the path, the example request sends no workspace header. This address is the beta Delete Session endpoint of the Claude API on Google Cloud (Anthropic managed).